**`--dry-run` versus pressing `d` in `ant apply`: different output?**

Both show the same detailed plan. For each new Claude API resource, it lists the resource's fields, and for each update, it gives a field-by-field diff.

What differs is the next step. Answering `d` happens at the interactive prompt, `Apply these changes? (y)es / (n)o / (d)etails`, in a run that is waiting for your approval. With `--dry-run`, the command prints the detailed plan and exits without changing anything:

```bash
ant apply agents/summarizer.md --dry-run
```

Use the flag when you only want to look, and `d` when you want the details first in a run you may approve. `ant apply` requires CLI version 1.30.0 or later.